Cost measurements for a Claude app are accurate only when the cache underneath them is working, and the cache most often breaks without any visible signal. This failure mode is called silent invalidation. Because of it, a cost-reduction search does not vary caching the way it varies model or effort. It treats prompt caching as configuration whose health has to be confirmed before the measured numbers can be trusted.